**How to fix tool failures on a Binder Gauntlet GPU machine**

Binder Gauntlet, from the `anthropics/life-sciences` repository, has Claude Code drive binder generators and structure predictors on your own GPU. `TOOLS.md` is the file in which you tell Claude how to call each tool. The guide's remedies for four failures follow.

1. **A tool crashes on start or cannot be found.** It may be off the path, its weights may be missing, or a scratch-directory or environment variable may be unset. Put the exact working command and any environment variables in `TOOLS.md`, and have the setup tool check run each tool's smallest example before the real session. According to the guide, Claude can usually work around failures that reach a log but cannot work around silent ones.

2. **A tool from the accelerated release prints `NOT ACTIVE` and exits with code 3.** The mode of that tool's kit cannot start on this machine, and a kit never drops back silently to the unmodified tool. Read the reason on that line. Most kits have a dry run that shows what would start:

   ```bash
   bash run.sh check
   ```

   Fix what the line names, or choose another mode and use it for the controls too.

3. **The accelerated ESMFold2 build in `fast` mode stops with a CUDA error.** The message is "illegal memory access" or "unspecified launch failure", part-way through a long input list. The cause is not documented. Re-run the unfinished inputs, which have no output. Folding fewer inputs per process avoids it, as does setting `EF2_GRAPH_CAPTURE=0`, which is slower.

4. **The GPU runs out of memory or everything slows.** Add the GPU's memory to `TOOLS.md`, run one tool per run and batch inside the run. On a small card, remove the largest predictor from the in-session screen and keep it only for the held-out check.